A developer at a publishing house wants Claude to search the internal style-guide MCP server. He copies the address that he uses locally, which ends in `/mcp`, and plans to label it `Style_Guide` in the configuration of the company's MCP tunnel in Claude Enterprise.

Both choices break the rules for a route, the one-line mapping from a name to an internal server. A route name uses lowercase letters, digits, and hyphens, so capitals and underscores are out, and `style-guide` fits. The internal URL has the form `scheme://host:port` with no path, so `/mcp` comes off and the port is written out. A valid route looks like this:

```yaml
docs: http://docs-mcp.example.corp:8080
```

The server's path goes in the connector URL in claude.ai instead. The tunnel stack needs at least one route.